A budgeting assistant streams Claude's advice to users, and its Java developer saves the words on screen to a history table. The product owner now wants three more columns: which tools Claude asked to call, why the reply ended, and how much usage the request consumed. The saved string has none of these.

The Anthropic Java SDK's `MessageAccumulator` covers all three. Fed every event of the stream, it assembles one final message containing the content, the tool calls, the stop reason and the usage. The developer passes each event to `accumulate`, reads the stream to its end, and calls `accumulator.message()`, which throws if the stream was left unfinished. Tool input in that message comes back as `{}` when it was cut off or wasn't valid JSON. For `client.beta().messages()`, `BetaMessageAccumulator` does the job.